**My parser reads `mcp_server_name` from every MCP block, but it finds nothing on tool calls. Isn't the field the same everywhere?**

The name differs by object in Claude's MCP connector (beta). An `mcp_tool_use` block, which records a call that Claude made, identifies its server in `server_name`, next to `id`, `name` and `input`:

```json
{
  "type": "mcp_tool_use",
  "id": "mcptoolu_014Q35RayjACSWkSj4X2yov1",
  "name": "echo",
  "server_name": "example-mcp",
  "input": { "param1": "value1", "param2": "value2" }
}
```

The longer `mcp_server_name` belongs to two other places. One is the `mcp_toolset` that you put in the request's `tools` array. The other is the `mcp_tool_listing` block, which records a server's tool list in responses under `mcp-client-2026-09-15` or `mcp-client-2026-11-21`. Branch on the block's `type` and read the matching field.